**Labeling a model handoff in streamed Claude API output**

Three needs arise when Claude API text is displayed live and a second model might step in after a refusal. The reader should see words as they arrive, the interface may want a marker where the handoff occurs, and the application may want to know which model produced the answer. A writing assistant, for example, could draw a divider at the takeover and record the answering model. All three are possible when streaming with server-side fallback, and Claude Platform illustrates them in "Streaming a response with server-side fallback".